**Q: So I'm building a little video room on iPhone with the Zoom Video SDK, and I keep wondering what should decide what my screen shows about the other people. Where is that supposed to come from?**

It should come from the SDK's callbacks. The Zoom plugin, a partner-built Claude plugin in Anthropic's knowledge-work-plugins repository, has an iOS Video SDK lifecycle guide that says to "Handle participant and media callbacks as the source of truth." In practice, your app renders remote state, meaning what it shows about the other participants and their media, from those events. The guide names this stage "Render remote state from events" and places it after starting local media and before leaving the session.